Do you have durable storage that survives from one run to the next, a wish never to fetch drained pages again, and a goal of minimal delay between an activity and its ingestion? Those three answers together select a consumption pattern for Anthropic's Compliance API Activity Feed. Periodic window polling by time range is the weaker match here, and the pattern to choose is cursor-driven incremental reads.